# Why tool runner and client spans can be missing from a trace

An OpenTelemetry trace of Messages API traffic may show the Claude API's server spans but no `anthropic.custom_tool_use` span, no `anthropic.messages.tool_runner` span, and no client span per request. The API isn't the emitter of those spans. They come from the Anthropic SDK running in your application, so they appear only once SDK tracing is set up there.